Seasonal turnover is heavy at a landscaping firm: crew leads leave in autumn and return in spring. The firm's roster app pulls only recently changed Claude Academy records, and its copy has drifted from reality.

The cause is the `updated_at_gte` filter on the Admin API's enrollments list, where an enrollment is one member's record in one course. The filter doesn't report an enrollment that leaves the list, such as when a member leaves the organization or deletes their Claude Academy data, so the app's old row simply stays. It also might not return an enrollment when its member rejoins, or when an email address or a course title changes.

The app can't rely on filtered reads for these events. Comparing its stored `id` values with an unfiltered listing shows the differences. The endpoint needs a `read:academy` Enterprise Admin API key and a Claude Enterprise organization without HIPAA readiness enabled.